**Do the SDKs add the EFS beta header for me?**

*I'm scripting customer-owned storage with the TypeScript SDK and some `ant` commands. Can I assume headers are handled on every call, including attaching the bucket to a workspace?*

Only partly. For Enterprise Frontier Safeguards (beta), the `ant` CLI and the SDKs, TypeScript included, send your credential and the `anthropic-version` header automatically. They also add `anthropic-beta: efs-2026-10-01` on External Storage requests, the ones dealing with Anthropic's record of your bucket.

Workspace requests that set `inference_data_privacy`, such as attach and detach, don't get the beta header automatically. On those, pass `efs-2026-10-01` to the SDK yourself. In the CLI, add this flag:

```
--beta efs-2026-10-01
```